**I made a page in Claude and would love for it to live at my own web address. Can WeInc's Domain for Anything plugin handle that? And what about a site I have with WeInc itself?**

It handles both. The Domain for Anything by WeInc plugin, listed in the Claude marketplace, can put a page made in Claude on a domain you own, and it can do the same for a WeInc website. The WeInc website case has a condition: WeInc's listing says that putting your WeInc website on your own domain is part of Starter, one of WeInc's offerings. Forwarding your domain to any link, by contrast, is free.